A junior analyst joins an insurance company's digital team and inherits an analytics setup built by someone who has left. It is full of items with unfamiliar names, and she wonders which kinds of item have a dedicated tool for describing them when she works from Claude.

The Adobe Customer Journey Analytics plugin for Claude, which gives access to Adobe Customer Journey Analytics data directly in Claude, has seven describe tools. Its marketplace listing names them:

- `describe_Cja`
- `describe_Dimension`
- `describe_Metric`
- `describe_Project`
- `describe_Audience`
- `describe_Segment`
- `describe_Calculated_Metric`

Six of the names refer to a type of item: dimension, metric, project, audience, segment and calculated metric. The remaining one, `describe_Cja`, carries the same "cja" letters as the listing's address, claude.com/marketplace/plugins/adobe-cja. She can add the plugin from that page with "Add to Claude."